# Questions and answers: worksite data at Presien

**What problem does Presien address?**
Construction and mining sites generate massive amounts of data, and Anthropic's case study of Presien states that less than 5% of it is ever acted on. The study also cites an estimate from the U.S. Bureau of Labor Statistics that every 104 minutes a worker in the U.S. dies from a preventable injury.

**Where does Presien's data come from?**
Computer vision models installed on the machines produce detection events. A vehicle moving without a spotter is one such event; a worker in a blind spot and an excavator too close to a boundary are others.

**What happens to a detection event afterward?**
It flows to the cloud, where Presien's vision-language model processes it. The event is stored next to machine telemetry, the company's safety policies and government regulations.

**How much does the system monitor?**
The case study reports that, with Claude, Presien achieved autonomous monitoring 24/7 across thousands of machines and millions of data points, with no manual review required.

**Can machinery manufacturers use this intelligence?**
Presien is offering that option to its OEM partners, the companies that manufacture excavators, mining trucks, bulldozers and other heavy machinery. Through MCP, the same kind of connection that links Claude to Presien's data, partners can embed Presien's intelligence directly inside their own platforms and have a native experience without switching tools.